**Strict tool use and context management within a request**

Strict tool use (`strict: true`) can interact with two Claude API context management features: compaction at a token threshold and tool result clearing. When a strict call doesn't match its schema, or names a client tool that isn't in the request, those two features might not run again until your next request. The pause is possible rather than certain, and it concerns the remainder of the current request.